**Q: Our team keeps most of its documents in Egnyte. Is there a way to have Claude look through them?**

Yes. The Claude marketplace has an Egnyte listing at claude.com/marketplace/plugins/egnyte, described as a way to "Securely search and analyze your Egnyte content." The page carries an "Add to Claude" link. Behind the listing is the Egnyte MCP server, which gives an AI agent a set of named tools for working with Egnyte content. For the two jobs in the tagline, the listing names tools such as `search` and `advanced_search` on the searching side, and `ask_document` and `summarize_document` on the analysis side.